**We run Proofpoint. I assumed it can't see anything people type into Claude. True?**

That assumption is wrong, because Proofpoint has an integration with the Claude Compliance API. It protects sensitive data in prompts, responses, and files using DLP (data loss prevention), AI-aware classifiers, and Insider Threat signals. Activity is also captured and retained for eDiscovery, supervision, and compliance purposes, so Claude gets controls consistent with the ones protecting the rest of your tech stack.

One limit applies to what the Compliance API can supply. Claude Enterprise exposes conversation content, while Claude Platform exposes activity feed events only, and prompts and model responses are not available there.